"A baseline that fails the bar" is one of the cases settled up front, together with the five decision rules, in a measured latency search, where many latency changes to a Claude API workload are weighed against each other on an eval. It covers a current setup that misses the quality bar. The search's first job then becomes finding a configuration (one combination of model, effort and thinking) that clears the bar. That configuration serves as the baseline from that point on.